**I normally close my handoffs with "please take a look." A colleague said that's too fuzzy. What should I be asking for?**

Name the action you want. The customer-escalation skill in Anthropic's customer-support plugin tells you to be clear about what you need from the team receiving the escalation, on the grounds that "investigate," "fix" and "decide" are different asks. "Please take a look" leaves the reader to guess among the three. As an illustration, intermittent API 500 errors with no known cause might call for an investigation, a confirmed bug might call for a fix, and a requested policy exception might call for a decision. State in the escalation which one applies.